**Q: Finance wants a reserve for cases where a customer's Claude billing fails and the charge falls back to us. How big should it be?**

That fallback doesn't exist. With Claude Platform's Linked billing (beta), a request whose `billing_policy` has `bill_to` set to `"user_profile"` ends in one of two ways: the Claude API bills the customer, or it refuses the request. It never shifts the charge to you. What you need is handling for refusals. On `/v1/messages`, read the code from `error.details.error_code`. Values you may see there include `user_profile_billing_not_authorized`, `user_profile_not_billable`, and `linked_organization_spend_limit_reached`.